**Q: Why would OpenShell 0.1.2's prover answer `unsupported` for every candidate policy built from gateway rules?**

The openshell-policy reference in anthropics/claude-quickstarts traced this to how the gateway sends rules. On OpenShell 0.1.2, a gateway-sent rule carries both a `port` field and a `ports` field. The prover reads such a rule as having no unambiguous port and answers `unsupported` for every candidate policy, which would leave every agent proposal for more access waiting on a person. The reference's `agentpolicy` tool handles it by emitting only one of the two forms, and it refuses a rule whose `port` and `ports` fields disagree.